`{"type": "disabled"}`, passed as the Claude API `thinking` parameter, requests a response without thinking, and its acceptance varies by model. Claude Opus 5 takes it when `output_config.effort` is `high` or lower, meaning `low`, `medium` or `high`, and returns a 400 when the effort is `xhigh` or `max`. Claude Opus 5.6, Claude Sonnet 5.6 and Claude Opus 5.5 keep thinking always on, so they return a 400 for this value whatever the effort level.